Every time her team adds another remote tool server, Dana pastes its login provider's address into a config file by hand. She has noticed that the rejection responses from some servers contain a header with a URL in it, which her code ignores.

That URL can replace the hand-pasting. Under the Model Context Protocol (MCP) specification, version 2026-07-28, an MCP server's 401 response may have a `WWW-Authenticate` header that includes `resource_metadata`. When it does, the MCP client extracts the URL from that parameter and sends a GET request to it. The MCP server replies with its protected resource metadata, the document (defined by RFC9728) that gives the authorization server's URL in its `authorization_servers` field. Clients must use the header's URL when it is present, so Dana's code should check for it first. Clients must also support well-known URI probing for servers that omit it.